**How do I install something from Anthropic's official plugin marketplace in Claude Code?**

Use Claude Code's plugin system, which installs directly from the `claude-plugins-official` marketplace. If you know the plugin's name, run this command with the name in place of `{plugin-name}`:

```
/plugin install {plugin-name}@claude-plugins-official
```

The other route is to browse for the plugin under `/plugin > Discover`. Before installing, heed the warning in the anthropics/claude-plugins-official README: make sure you trust the plugin, because Anthropic does not control what MCP servers, files or other software plugins include and cannot verify that they will work as intended or that they won't change.